**Three ways to request unbuffered input from runner tools**

Getting tool-argument fragments as they are generated, at the cost of server validation, takes one of three forms with the Claude tool runner (beta). Python code decorates the function with `@beta_tool(eager_input_streaming=True)`. TypeScript code on an SDK older than 0.136.0 copies the tool and adds the field:

```ts
const tool = { ...betaZodTool({...}), eager_input_streaming: true }
```

On `@anthropic-ai/sdk` 0.136.0 or later the spread is unnecessary, because `eager_input_streaming` is an option of both `betaTool()` and `betaZodTool()`.